The method `messages.batches.create` of an `anthropic.Anthropic()` client is how the Claude API Python SDK submits a batch of PDF requests to the Message Batches API. Its `requests` argument takes a list of dictionaries, and each dictionary is one individual request. Here `pdf_data` is a base64-encoded PDF:

```python
import anthropic

client = anthropic.Anthropic()
message_batch = client.messages.batches.create(
    requests=[
        {
            "custom_id": "manual-summary",
            "params": {
                "model": "claude-opus-5-6",
                "max_tokens": 1024,
                "messages": [
                    {
                        "role": "user",
                        "content": [
                            {
                                "type": "document",
                                "source": {
                                    "type": "base64",
                                    "media_type": "application/pdf",
                                    "data": pdf_data,
                                },
                            },
                            {"type": "text", "text": "Summarize this manual."},
                        ],
                    }
                ],
            },
        },
    ]
)
```